An ERP administrator is irritated. He said yes to all the data fixes, yet the assistant came back with a question about another kind of fix, and it feels like red tape. The Claude for Manufacturing plugin's `approval-gates.md` file says its reason for limiting a blanket yes is practical, not procedural. It offers two examples: "restore the leading zeros" and "pick one of two duplicate work orders." Both get called fixes, and only one of them is safe. A word like "everything" does not tell them apart, so the file limits the approval to what was visible: "A yes reaches only what a person could see when they said it." The administrator's yes therefore applies to the classes of fix he was already shown. Unshown classes are presented first, and duplicates, having no automatic fix, are never applied by any yes.